**The terminal's own `ssh` in a Claude Desktop SSH session**

The terminal of a Claude Desktop SSH remote session runs its own `ssh` in two cases: when it can't use the connection that carries the session, and whenever the built-in SSH client makes that connection. In Claude Desktop 4.16336.0 or later, this `ssh` leaves the forwarding, Kerberos delegation and command settings off. Earlier versions apply the host entry's forwarding, Kerberos delegation and `LocalCommand` settings, so this line forwards the user's SSH agent to the host:

```
ForwardAgent yes
```